A newsroom's systems administrator needs to stop Claude from using any outside website during a migration week. He does not want to write out hundreds of domains.

In Claude Desktop on third-party (3P) deployments, one entry in `builtinBrowserBlockedDomains` (since version 2.2553.0) handles it. That key lists sites Claude may not open, read, or act on in the built-in browser. A `*` entry blocks every external site while `builtinBrowserDefaultDomainPolicy` is `allow`. Under the `block` policy, `*` does nothing.

```json
{
  "builtinBrowserDefaultDomainPolicy": "allow",
  "builtinBrowserBlockedDomains": ["*"]
}
```

When he returns to blocking individual sites, the entries use the format of the plain ones in `allowedEgressHosts`, without `$packageManagers`. An entry of `example.com` also covers `www.example.com`, but no other subdomain, so `news.example.com` is not covered by it.